Listing Claude Tag objects in Terraform calls for a plural data source from the Anthropic provider. All of your organization's Bundles come from `anthropic_beta_claude_tag_bundles`, and one Bundle's targets (its attachments to channels or workspaces) from `anthropic_beta_claude_tag_bundle_targets`. Workspaces that are set up come from `anthropic_beta_claude_tag_slack_workspaces`, and the channels set up in a workspace from `anthropic_beta_claude_tag_slack_channels`. A single object uses the singular name: `anthropic_beta_claude_tag_bundle`, `anthropic_beta_claude_tag_bundle_target`, `anthropic_beta_claude_tag_slack_workspace`, or `anthropic_beta_claude_tag_slack_channel`. The underlying API is in beta and limited to Claude Enterprise organizations.